Three steps are free for someone putting a business online through WeInc in Claude: creating the required WeInc account when Claude prompts for sign-in, making the website, and publishing it at its weinc.app address. A custom domain, meaning the owner's own web address, falls under a paid WeInc plan. These are the account and pricing terms listed for Instant Website by WeInc.